**Briefing: Capabilities and Tools of the Jotform Sign Plugin for Claude**

*Subject.* Jotform Sign, an e-signature plugin in the Claude marketplace.

*Preparing a document.* The plugin can place fillable fields, meaning the spots that a recipient completes, into a document. Signature fields, dates, and initials are the kinds that its listing names, alongside other fillable fields. It can also configure who receives the document, the signing order, and approval workflows.

*After sending.* Users can follow each document's status, and signed documents are managed in one place.

*Range of documents.* The marketplace listing gives these use cases: employment contracts and onboarding documents; client agreements and service contracts; NDAs and confidentiality agreements; consent and waiver forms; sales proposals and approval workflows; vendor and partnership agreements; rental and lease agreements; and internal approvals, policies, and acknowledgments. Approvals appear twice in that list, once with sales proposals and once with internal policies.

*Tools.* Eleven tools are listed for the plugin, in this order:

1. `create_sign_document`
2. `display_sign_document`
3. `edit_sign_document`
4. `update_sign_document_content`
5. `get_signers`
6. `update_signer`
7. `get_signing_status`
8. `send_for_signature`
9. `list_submissions`
10. `mcp_app_request`
11. `search`

Four of the names contain `sign_document`, and two refer to signers. The remaining five are `get_signing_status`, `send_for_signature`, `list_submissions`, `mcp_app_request`, and `search`.